**My Skills list never changes between requests, so publishing a new version of a custom Skill can't affect prompt caching, right?**

It can, if the Skill is set to `"version": "latest"`. When you list Agent Skills in the `container` parameter of the Claude Messages API, Claude receives each Skill's name and description in the system prompt, and that text belongs to the prefix that prompt caching reuses. With `"latest"`, a newly published version that changes the Skill's description can invalidate the cached prefix, even though your request looks the same as before.

Pinning the custom Skill to a version ID helps caching for this reason. The entry in the `skills` list becomes:

```json
{
  "type": "custom",
  "skill_id": "skill_01AbCdEfGhIjKlMnOpQrStUv",
  "version": "skver_01AbCdEfGhIjKlMnOpQrStUv"
}
```